So that each new marketing email starts from what a company already knows, two kinds of information are gathered up front. One is a set of lasting facts that the user saves, for example products, offers and policies. The other is the logo, colors, fonts and tone of voice, drawn from a reading of the company's website. That second set is named "Brand DNA", and the Claude plugin that builds it is Migma.